**Q: I'm building a dashboard of failed tool calls from Claude Cowork. I can see which calls failed, but not why, or what arguments went in. What's missing?**

Your content capture probably doesn't include tool details. Claude Cowork's OpenTelemetry events, available on Team and Enterprise plans, record every tool call Claude makes during a session, including MCP calls, with the tool name, success or failure, and execution time.

Two further items appear only when content capture includes tool details: the tool's parameters, which for MCP tools include the MCP server and tool names, and the error message when a tool fails. Content capture is set through the `otlpContentCapture` device policy, which applies to sessions started from Claude Desktop. Tool parameters may include sensitive values, so plan retention and access before enabling it.